Fifty parallel workers fetch flagged chats for a stock-photo marketplace's search assistant on Claude Platform on AWS. Many calls come back as 429, a few as 503, and the job marks all of them as permanent failures.

It should retry them later, which is the remedy when a Safety Cases API request returns 429 or 503. On Claude Platform on AWS or Claude Models on Google Cloud (Anthropic managed), message reads, meaning requests to read a flagged message, also need to stay within their rate limit, so the developer should cut the job's pace to fit. A read that keeps returning 503 needs more than patience. If the workspace has a customer-managed key, she checks that key. If the message stays unreadable, she investigates another way: the Transcript in the workspace's Case bucket if there is one, or her own logs.